The shared state pattern, in which agents coordinate by reading and writing a common persistent store, removes the coordinator as a single point of failure. Anthropic's post "Multi-agent coordination patterns" explains that if any one agent stops, the others continue reading and writing. It contrasts this with orchestrator and message-bus systems, where the failure of a coordinator or router halts everything.